**Q: Is there a way to pull up everything on one person in GoHighLevel through Claude? What shows up?**

The `contact-card` skill does this. It is part of Contact Manager for GoHighLevel, the plugin that MakeBox AI lists in the Claude marketplace, and it shows everything about one GoHighLevel contact on one page. The page covers the contact's details, tags, owner, notes, tasks, visits, deals and last message. Besides displaying that information, `contact-card` can add a note to the contact, which it does after approval. Its description says to use it when someone asks for everything about a contact.